To register an OpenTelemetry collector with the Claude API, a caller must supply only two things: where the collector is and which workspaces it should cover. These are the `endpoint_url` and `workspaces` body parameters. A readable label of 1 to 255 characters goes in `display_name`, delivery headers go in `headers`, and trace options go in `traces`, but all three can be skipped. Without `traces`, default trace settings apply throughout. This is the body format of the beta Create a Telemetry Destination call.